`pip install pypdf` is the kind of line an Agent Skill should include when its instructions depend on a Python package. It tells Claude exactly which package is required rather than assuming it is present, and usage code follows it:

````markdown
Install required package: `pip install pypdf`

Then use it:
```python
from pypdf import PdfReader
reader = PdfReader("file.pdf")
```
````

Installation depends on the platform. Skills on claude.ai can install from npm and PyPI, while the Claude API environment has no network access and no runtime package installation.